Teachers configure their own lesson-plan assistants in Noor's no-code builder, which runs on Claude Opus 4.5. Some save odd combinations of reply length and reasoning allowance, and the failure only shows up in class. Noor wants to validate the form on save.

The allowance is `budget_tokens`, part of extended thinking (deprecated). The Claude API returns a 400 error in four cases that the form can catch:

- `budget_tokens` is under 1,024.
- Without interleaving, `budget_tokens` equals or exceeds `max_tokens`.
- With interleaving, `budget_tokens` exceeds the model's context window.
- `max_tokens` is 0.

Interleaving means thinking between tool calls, enabled by the `interleaved-thinking-2025-05-14` beta. The last case also rules out a feature Noor had considered: cache pre-warming relies on `max_tokens: 0`, so it isn't possible with extended thinking.